**Choosing a second model when Sonnet does the everyday work**

Three needs point to three setups when Sonnet is the main model in Claude Code. Catching routine oversights at lower cost calls for a second Sonnet. Handing planning, ambiguous failures and completion checks to another model while Sonnet keeps the routine turns calls for Opus. Getting Fable's input only at decision points, without running it for the whole task, calls for Fable and needs Fable access. The second model has to rank at or above the Sonnet version in use, so Sonnet 5 needs Opus 4.7 or later. It is set through the deprecated advisor tool.